`flash.py` in the m5-onboard skill (Anthropic's cwc-makers plugin for M5Stack devices) parses esptool's stdout to tell a harmless failure from a real one. According to the skill, the post-flash `watchdog-reset` teardown step can fail even when the flash succeeded, so the script treats that specific failure as non-fatal when `Hash of data verified` appeared. If needed, the orchestrator `onboard.py` falls back to `flash.native_reset()` and then to coaching the user through a manual RESET. The skill adds that native-USB flashing can intermittently throw `Lost connection, retrying` mid-erase, and esptool recovers.